**How can an agent stop forgetting a returning user's preferences?**

Most agents begin every conversation from scratch. A shopper explains their size, their budget and the materials they won't buy, comes back later, and has to say it all again, which makes the experience feel generic. Claude Managed Agents addresses this with Memory, a public beta feature built on memory stores. While a session runs, Claude jots down what matters about the user in the store. Those notes persist after the session, so a later session with the same store attached picks up the preferences automatically.